`--fallback-model` is a Claude Code CLI flag that turns on automatic fallback to one or more other models. The fallback happens when the primary model is overloaded or not available, for example because the model has been retired. Its value is a comma-separated list, and Claude Code tries the entries in the order written:

```bash
claude --fallback-model sonnet,haiku
```

Here `sonnet` is tried first and `haiku` second. A chain that should persist across sessions belongs in the `fallbackModel` setting instead. When both are present, the flag overrides the setting.